**Q: Surely a longer, more elaborate prompt beats a short one, so I should put everything in from the start?**

No. Anthropic's guide "Best practices for prompt engineering for 2026" warns against over-engineering and says that "Longer, more complex prompts are NOT always better." Its recommended process runs the other way: start simple, add complexity only when it is needed, and test each addition to see whether it actually improves the results.

The guide also says to expect revisions, because the first prompt rarely works perfectly. In practice that means writing a plain version, looking at the output, adding one thing such as an example or a format instruction, and checking whether it helped.